An office manager named Abena was writing a short tip sheet for coworkers who use Claude on Android phones. One coworker had asked what the small panel of Claude buttons on the home screen actually does, and Abena wanted to describe each button correctly.

The panel is the Claude Android widget, available on Android 8.0 Oreo and above, and it offers three quick-access buttons. The primary chat button, which shows Claude's spark icon, starts a new conversation. The camera button is for capturing images and sharing them with Claude. The microphone button is for voice dictation. Abena can list them by need: a coworker who wants a fresh chat taps the spark, one with something to show taps the camera, and one who prefers to speak taps the microphone. Her sheet should add that interactions started through the widget count toward the usage limit.